A subtitle-translation tool calls Claude in two ways: its web app uses the Claude API, and its batch worker goes through Google Cloud. The team's planning spreadsheet has a single "last day" column per model, copied from the Claude API schedule.

That sheet needs a second column. For Claude Models on Google Cloud (Google managed), the offering that Google operates within Agent Platform, Google sets the lifecycle dates, and they can differ from the Claude API schedule. The same model, such as the deprecated Claude Sonnet 4 (`claude-sonnet-4@20250514` on Agent Platform), may therefore have a different retirement date on each side.

The worker's dates come from Google Cloud's Anthropic Claude models on Agent Platform page, which lists each model's current retirement date. Anthropic's Model deprecations page explains what the statuses Deprecated and Retired mean.